Drafting a shareholder resolution, an employment contract, a loan contract or a management contract for a GmbH or UG is among the document tasks Claude can take on. Existing papers are covered too: receipts, contracts and Bescheide (official notices) can be searched, read and given names. The connector that provides this is Legistry, available in the Claude marketplace for German companies.